**Worked example: sorting keys for the Admin Console in Claude Desktop on 3P**

An IT team keeps templates for four Claude Desktop on 3P (third-party) connection types and wants to know which managed-configuration keys also work with the Admin Console. The test is whether a key carries the Admin Console badge.

**Gateway template.** `inferenceGatewayBaseUrl`, `inferenceGatewayAuthScheme`, `inferenceGatewayAutoModeServerChecks` (Server-side Auto mode checks) and `inferenceStreamIdleTimeoutSec` (Stream idle timeout) are badged. `inferenceGatewayApiKey`, the gateway API key, is not.

**Bedrock template.** The region, base URL and service tier keys pass: `inferenceBedrockRegion`, `inferenceBedrockBaseUrl` and `inferenceBedrockServiceTier`. So do `inferenceBedrockProfile` (AWS profile name), `inferenceBedrockAwsDir` (AWS config directory) and `inferenceBedrockAwsCliPath` (AWS CLI path). The AWS bearer token, `inferenceBedrockBearerToken`, has no badge.

**Vertex AI template.** All four keys in it are badged: `inferenceVertexProjectId` for the GCP project ID, `inferenceVertexRegion` for the GCP region, `inferenceVertexBaseUrl` for the Vertex AI base URL and `inferenceVertexCredentialsFile` for the GCP credentials file path.

**Azure AI Foundry template.** It holds `inferenceFoundryResource` (Azure AI Foundry resource name) and `inferenceFoundryBaseUrl` (Azure AI Foundry base URL), and each works with the Admin Console.

**Result.** Two keys in these templates lack the badge: the gateway API key and the AWS bearer token. The team adds two more unbadged keys to its notes for later templates, `inferenceAnthropicApiKey` (Claude API key) and `inferenceAnthropicAwsApiKey` (AWS API key). Unless a label on a key says otherwise, these can be set in an MDM (mobile device management) profile or the local configuration file, or returned from a bootstrap server.